**Q: Once you're a Core Maintainer of MCP, isn't the seat permanent even if you stop showing up?**

It isn't. In the Model Context Protocol (MCP) project, Lead Maintainers review a Core Maintainer after 6 months without participation in governance or technical decisions, and they may move that person to emeritus status. Emeritus role-holders keep their recognition in `MAINTAINERS.md` and release notes but hold no duties or privileges.

Core Maintainers, who provide project-wide technical leadership, should also say early when their availability drops rather than wait for that review. The role that is held for life is a different one: Lead Maintainer, the project's founding role.